**Which findings can wait?**

Chioma, a freelance designer, validated her color-palette plugin and cleared the serious findings. What remains is a few items with the Warning result and one with the Note result. She has been treating every line of the report as a chore to finish before she can move on.

She doesn't have to. In the Claude plugin directory's validation report, produced by the **Validate** button in the developer portal at claude.ai/directory/manage, a Warning is shown to her, and she can submit without fixing it. Leaving one unfixed doesn't exempt the plugin from the rules, since it still has to follow the Anthropic Software Directory Policy.

A Note only gives information, and nothing needs fixing. With just Warnings and Notes left, and nothing marked **Blocking**, Chioma can continue through the form and submit.